Residents of a mid-sized city text a hotline about potholes, broken streetlights and missed bin pickups. The developer's keyword list sends "light out on the garbage truck" to the wrong department, and the flood of messages after a storm makes an expensive model hard to justify. Each message needs a department, a street address pulled from the text, and a quick acknowledgement.

Claude Haiku 5.5 fits this job. It is the fast, low-cost model for high-volume, latency-sensitive work: classification, routing, extraction and sub-agent tasks (small jobs handed off by a larger agent). Choosing a department is routing, and pulling out the address is extraction.

It is the current Haiku, the default when someone asks for "Haiku", and the successor to Claude Haiku 4.5. Prompts of 100K tokens or fewer cost $0.10 / $0.50 per million tokens (input / output); longer prompts cost $0.50 / $2.50.